**Q: Should I number the lines when I return file contents to Claude's text editor tool, or is raw text fine?**

Raw text is allowed, since line numbers are not a requirement. Two parameters of the Claude API's text editor tool (`str_replace_based_edit_tool`) depend on them, though. One is `view_range`, which lets the `view` command read a chosen span of lines. The other is `insert_line`, which tells the `insert` command where to add content. For either to work successfully, numbering is essential. Put the number at the front of each line in the `tool_result` content you return for a `view` call:

```text
1: def is_prime(n):
2:     """Check if a number is prime."""
3:     if n <= 1:
4:         return False
```

Include the prefixes whenever you want Claude to inspect particular sections or insert at precise locations.